An e-book publisher converts manuscripts with a TypeScript assistant. Conversions are slow, so each call gets an instant running reply and a final one minutes later. The next sprint adds a beta feature, server-side `fallbacks`, and the developer wants a rename list before touching the code.

The program relies on async tools on the Claude Messages API, and those carry over: the TypeScript SDK's beta types have `status` on tool results and the wait tool too. The request becomes `client.beta.messages.create` with the beta feature's header, and the types become `Anthropic.Beta.BetaToolUnion`, `Anthropic.Beta.BetaMessageParam`, `Anthropic.Beta.BetaToolResultBlockParam` and `Anthropic.Beta.BetaContentBlock`.

```typescript
const tools: Anthropic.Beta.BetaToolUnion[] = [
  { type: "wait_20261101", name: "wait", max_wait_seconds: 600 },
];
const messages: Anthropic.Beta.BetaMessageParam[] = [];
const results: Anthropic.Beta.BetaToolResultBlockParam[] = [];
let content: Anthropic.Beta.BetaContentBlock[] = [];
```

Without a beta feature in play, the rename is unnecessary, because async tools need neither the beta call nor a beta header.